An IT support contractor dislikes the form letters he receives, where only his company's name has been swapped in. He wants to write to a list of firms without sending the same thing, and for one firm he knows no recent news at all.

The sample batch output of the outreach-composer skill, in Anthropic's Small Business plugin, shows how this is handled. All 12 prospects in the sample get the same 4-message sequence, but the opening differs:

```
Personalization: each message 1 opens with that company's own trigger —
no shared opener, no merge-field templating.
```

A trigger is a specific event at that company, such as a Facilities Manager job posting or a second location opened in February. For a company where nothing was found, the sample entry reads "No trigger found — honest cold intro, shorter". The contractor's quiet firm would get that shorter, honest cold introduction.